**We got the approval notice for an Anthropic verification program. That means everyone in our organization can use it now, right?**

Not yet. Approval leads Anthropic to issue what it calls a "program" to your organization, but a program has to be assigned to a group of people within the organization before anyone can use it. In the Claude Console, that group takes the form of workspaces. Some programs, such as the Cyber Verification Program, apply to qualifying workspaces automatically, and others apply by assignment. An organization Admin can see which kind you have under Organization settings > Programs in the Console.